**A site that looks fine on a laptop and fails everywhere else**

A volunteer who runs a neighborhood library's website notices that visitors on phones have to pinch and scroll sideways, and one patron who navigates by keyboard cannot tell which link is selected.

Anthropic's frontend-design skill, part of the claude-plugins-official repository, tells Claude to build every interface to a quality floor, a minimum standard, and to do so without announcing it. The floor has five parts:

- The layout is responsive down to mobile.
- Keyboard focus is visible.
- Reduced motion is respected.
- The design is visually accessible.
- The color palettes are harmonious.

Under this guidance, the library's phone layout and keyboard highlight are part of the baseline work. The page meets them without calling attention to the fact that it does.